The author of an event-ticketing assistant guesses at malformed replies by scanning them for missing fields, then tries to coax the same loop onward. Claude Platform offers a direct signal. With the tool runner, the beta SDK helper that runs the tool-calling loop, the developer reads the stop reason of the final message. On models later than Claude 5.5, the value `schema_enforcement_failed` marks the rare response that didn't match its schema. The runner exits its loop at that stop reason unless code changed the messages in that turn.

In the Python SDK, with `runner` created by `client.beta.messages.tool_runner(...)`:

```python
final_message = runner.until_done()
if final_message.stop_reason == "schema_enforcement_failed":
    ...  # start a new runner without this turn
```

To retry, the developer creates a new runner whose messages leave out the failed turn.